Suppose a limited partner's statement used 12.40% ownership while the fund's NAV (net asset value) pack shows 12.38% after a Q1 transfer, so the allocated P&L differs. The ownership percentage is the input driving the mismatch, and naming it explains the difference. This example comes from the `nav-tieout` skill in the statement-auditor agent plugin of Anthropic's anthropics/financial-services repository. The skill has Claude compare every statement line to its recomputed value at a tolerance of `0.01` and identify the driving input for each mismatch.